Keeping JavaScript or TypeScript code formatted without thinking about it, and getting lint errors fixed automatically, are two goals that Claude Code hooks can serve. The claude-automation-recommender skill (claude-code-setup plugin) suggests a PostToolUse hook on Edit/Write for each. The formatting hook uses Prettier, which the skill detects from `prettier.config.js`, `.prettierrc` or `.prettierrc.json`. The lint-fixing hook uses ESLint, detected from `eslint.config.js`, `.eslintrc` or `.eslintrc.json`.